**Design note: inspecting and correcting what a Managed Agents agent remembers**

*Context.* Our coding agent runs on Claude Managed Agents through the Claude API. Sessions start with a fresh context by default and lose their state when they end, so we use a memory store (beta) to carry project conventions and prior mistakes forward. Since later sessions rely on what the agent wrote, we want to review and repair it.

*Direct access.* Each document in a store is a memory, identified by a path. Engineers can read and edit a memory through the API or the Claude Console. We use this to tune wording, import material, and export what has accumulated.

*History.* Any change to a memory creates a memory version, which is immutable. The versions form an audit trail of what the agent wrote and allow point-in-time recovery if a memory goes wrong.

*Listing.* Review tooling calls `GET /v1/memory_stores/{memory_store_id}/memories`. The server defines the result order and keeps it stable. The endpoint acts the same whether the request carries the `agent-memory-2026-07-22` or the `managed-agents-2026-04-01` beta header, including how `path_prefix` and `depth` apply. The tooling sends one of them, because both together on a memory store request return a `400`.

*Retention.* Session transcripts persist until we delete them, since sessions are stateful resources. Memory is not eligible for zero data retention (ZDR), apart from self-hosted Managed Agents under Legacy ZDR.